**Reading an organization-wide webhook endpoint in Terraform**

A webhook endpoint in an Anthropic organization can be owned by the organization itself and not by any single workspace. The endpoint is an HTTPS URL that subscribes to events, and every subscribed event arrives there as a signed request. In Terraform, an endpoint of this kind is represented by the `anthropic_beta_organization_webhook` data source. It ships in the Anthropic Terraform provider, public beta software whose only official source address is `anthropics/anthropic`.